An IT support technician gets two tickets from developers whose remote links to Claude Code sessions dropped. One screenshot says a token was unavailable, and the other mentions a failed JWT refresh. She wants to know whether claude.ai refused their accounts.

Neither message describes a refusal. In Claude Code's Remote Control, both point to a missing saved login token:

```text
Remote Control disconnected — OAuth token unavailable — run /login to restore Remote Control
Remote Control disconnected — JWT refresh failed: no OAuth token — run /login
```

`OAuth token unavailable` means Claude Code had no saved login token when the connection's short-lived credential came due for renewal. `JWT refresh failed: no OAuth token` means Claude Code found no saved login token to renew with.

Both developers run `/login`. The first is reconnected automatically, and the second also runs `/remote-control`.